**Two conditions for re-running the quality eval**

The quality eval is repeated after a preserved-thinking fix when two things hold: the eval exists, and the change belongs to the behavior-affecting kinds. Preserved thinking is the Claude API check, on models such as Claude Fable 5.2 and Opus 5.5+, that invalidates `thinking` blocks following an edit to sent history. Timing is fixed as well. The `prefix_diff.py` pair diff is read first, and the eval waits until the first-break pair, the two requests where the conversation first broke, has no edits left.